`Timeout` on an `AnthropicClient` expects a `TimeSpan`, so the file needs `using System;` next to `using Anthropic;`. Setting it gives the Anthropic C# SDK a custom request timeout in place of its default. That default, for non-streaming Claude API requests, is 10 minutes, or shorter (down to 30 seconds) when `MaxTokens` is below 20,000. A client created as shown applies a 42-second timeout:

```csharp
using System;
using Anthropic;

AnthropicClient client = new() { Timeout = TimeSpan.FromSeconds(42) };
```